**Getting an API key to an MCP server started by a test client**

An API key set in a test script's environment does not reach the MCP server that the script launches over stdio unless it is handed over by name. With the MCP TypeScript SDK v2, this is done in the transport's `env` option:

```typescript
env: { ...getDefaultEnvironment(), EXAMPLE_API_KEY: process.env.EXAMPLE_API_KEY ?? "" }
```

Any other setting that the server reads is added in the same way. The reason is the behavior of `StdioClientTransport`, from `@modelcontextprotocol/client/stdio`, which supplies the child process with nothing beyond a safe default set of variables such as `PATH` and `HOME`.